**The `agent.custom_tool_use` event**

`agent.custom_tool_use` appears on a Claude Managed Agents event stream when the agent invokes a custom tool, meaning one declared on the agent with `"type": "custom"` and executed by the client. In the Python SDK's beta sessions API, `event.name` gives the tool's name and `event.input` its arguments. A third field, `evaluated_permission`, decides whether the client runs the tool.

```python
import json

with client.beta.sessions.events.stream(session_id=session.id) as stream:
    for event in stream:
        if event.type == "agent.custom_tool_use":
            print(f"Custom tool call: {event.name}")
            print(f"Input: {json.dumps(event.input)}")
            # check event.evaluated_permission before running it
```